**Can structured output be streamed and still end up typed in Java?**

Yes. A book recommendation feature, for instance, can stream Claude's structured output and finish with a message typed to its `BookList` class. The Anthropic Java SDK handles this through the same accumulator used for ordinary streaming. Create it with `MessageAccumulator.create()`, give it each event, and name the class when requesting the result.

```java
MessageAccumulator accumulator = MessageAccumulator.create();
try (StreamResponse<RawMessageStreamEvent> streamResponse = client.messages().createStreaming(params)) {
    streamResponse.stream().forEach(accumulator::accumulate);
}
var typedMessage = accumulator.message(BookList.class);
```

The call that delivers the typed message is `accumulator.message(BookList.class)`.